**Offline does not mean sealed: internet blocking in Claude Managed Agents**

Imagine a script inside a sandbox pod that has no route to the public internet but holds a token of its own for your self-hosted Claude Managed Agents server. That script can still move data out of the sandbox by storing it on the server. This example shows the limits of the setting that blocks internet access on a Kubernetes install, `egress.mode: closed` in `cma-values.yaml`. Other limits exist too. Read about them in the documentation that ships in the release archive before you give agents real tasks.